The error log of a bike-repair booking assistant fills with one line after an upgrade to Claude Opus 5.6: `"thinking.type.disabled" is not supported for this model`. The developer had turned reasoning off because scheduling questions are easy.

Claude Opus 5.6, Claude Sonnet 5.6 and Claude Opus 5.5 return this 400 when a request sends `thinking: {type: "disabled"}` or `budget_tokens`. On these three models the fix is to drop the `thinking` field and control reasoning depth through `output_config.effort`, whose default is `medium`. The corrected request has no `thinking` key and states the effort explicitly:

```json
{
  "model": "claude-opus-5-6",
  "max_tokens": 500,
  "output_config": {"effort": "medium"},
  "messages": [{"role": "user", "content": "Can I book a brake check on Saturday?"}]
}
```